**`Foundry User` and `Cognitive Services User` roles for a gateway**

`Foundry User` and `Cognitive Services User` are the two roles that fit a Claude apps gateway sending model requests to Microsoft Foundry. As the RBAC setup step, grant one of them to the gateway's identity, on the Microsoft Foundry resource. This applies when `gateway.yaml` has an upstream, meaning an inference destination, with `provider: foundry`, whose `resource` field names that resource.